**A second pause brings a new token**

An application resumes a long Claude response, and the continuation stops again before the turn ends. That can happen whenever the total output is much larger than `max_tokens` or the server timeout permits in one request. The application repeats the step: it appends the new complete blocks and sends the new resumption token. Resumable Messages, in beta on the Claude API, allows a turn to take multiple resuming requests this way.